Mei's platform team runs Claude Code through Amazon Bedrock. She connected an internal server that should offer deployment playbooks, yet none of them are available. A friend on a personal Pro plan got similar playbooks with no setup, so Mei suspects her own configuration.

Her playbooks are MCP skills, which a Model Context Protocol server provides alongside its tools. On a cloud provider such as Amazon Bedrock, Claude Code keeps MCP skills off until an administrator turns them on. Mei's next step is a request to her administrator.

The administrator's role extends to compliance settings. For other sign-ins, settings such as HIPAA or zero data retention restrict where MCP skills are supported; on a cloud provider, the administrator decides instead. Mei also needs a supported model: a Fable model, or Claude Opus 4.8, Sonnet 5, Haiku 5.5, or later.